**My understanding is that everything in a Claude apps gateway policy's `cli` block gets handed to Claude Desktop, including our hooks. Correct?**

Not everything. The bootstrap response, which is the configuration Claude Desktop fetches from `/user/bootstrap`, is largely derived rather than copied. The gateway builds it from the matched policy's `cli` or `code` block together with top-level gateway config, and that produces the model list, the disabled tools, the egress allowlist, and an OTLP telemetry endpoint. Keys that have no Claude Desktop equivalent are omitted from that response. `hooks` is one example, and scoped permission rules such as `Bash(npm *)` are another. Of the `permissions.deny` entries, the bare tool names are the ones that become disabled tools in Claude Desktop.